**Annotated dry run: previewing a Claude Tag sync before it writes**

A team's own script prints pending changes before it syncs Slack channel settings from a repository through the Claude Tag API (beta, Claude Enterprise organizations only). The script has finished two of the sync's three steps. It located each channel by Slack's workspace and channel IDs, and it compared each channel's stored values, as opposed to inherited ones, with the configuration. Step three, sending differences and clearing undeclared settings, is waiting on this preview:

```text
#design    instructions   changed
#vendors   guest_policy   restrict -> null
#random    enabled        false -> null
#launch    guest_policy   changed
#new-team  (not found)    set up
```

**#design** has revised instructions, which match none of the three risky changes to check for.

**#vendors** stores a guest policy of `restrict`, under which Claude doesn't answer while a Slack guest is in the channel. The configuration doesn't declare it, so the sync would send `null`. Clearing it can let Claude answer with a guest present.

**#random** stores `false` for `enabled`. Once that is cleared, the channel inherits from its workspace and the organization's Slack defaults, which can turn Claude on.

**#launch** gets a different guest policy, and any change to a guest policy can end Claude's running sessions in the channel. The #vendors line carries this risk too.

**#new-team** is missing, so the sync sets it up.

To keep #vendors and #random as they are, the team declares those values in the configuration and reruns the preview. Two settings get special handling at write time: the reply mode (how Claude takes part in a channel) can't be cleared, and an environment refused with `runner_pool_restricted` is reported to an organization owner while the other settings are resent.